Fatima's Dockerfile for an invoice-extraction agent is otherwise pure Python, yet she added a Node.js layer. She knew that the Claude Agent SDK launches the `claude` CLI as a subprocess and assumed the CLI needed Node.js to run.

For most installs, that layer is unnecessary. The Python and TypeScript Agent SDKs both bundle a native Claude Code binary, and the spawned CLI needs no separate Node.js install. Her Python container needs Python 3.10+, the SDK's own runtime. A TypeScript project still needs Node.js 18.14+, because that is the TypeScript SDK's language runtime.

There is an exception: the bundling covers most installs, not all. Some installs need a separate native Claude Code install, and the install note in the Agent SDK quickstart identifies them. Fatima should check whether her setup is among those when she rebuilds the image.